**I own our organization in Claude for Government. A colleague says signing in to the web portal shows her own usage right away, but I always get admin screens. How do I see my personal pages?**

Scroll to the page footer and select the **Switch to user view** link. Organization owners in Claude for Government land in the organization admin area when they sign in to the web portal, while regular users with no administrative role land in the Account portal, which explains the difference between you and your colleague. The link works at any time and opens your own account pages, where you can see your account details, your personal usage allowance, and your active sessions.